**Do I need my own storage layer to move data in and out of an agent run?**

*We're designing a pipeline on Claude Managed Agents: reference documents go in, a generated report comes out. Should I plan for a separate bucket?*

On cloud environments, the Files API already carries files in both directions. For inputs, upload each document, then attach it to the session as a `type: "file"` resource using its `file_id`. The agent finds it under `/mnt/session/uploads/`. For results, have the agent write to `/mnt/session/outputs/`. Whatever lands there is captured by the Files API, and you list and download it afterwards. The session-filtered list call needs the `managed-agents-2026-04-01` beta header. Self-hosted sandboxes are the exception: they have no `/mnt/session/outputs/`, so you collect deliverables yourself there.